Claude for Desktop on a Mac, with Messages and Notes connected, can turn a text thread into a researched note. The user points Claude to a message thread, and Claude finds the relevant conversation, looks up options on the web, and writes a structured note to the Notes app. A friend's text asking for a potluck dessert, for instance, can become a saved recipe plus a shopping list grouped by store section.